**Q: I administer Claude Code for our organization. Many people use a plugin for which we now keep a vetted copy in our own marketplace. Can I switch them over centrally without everyone setting it up again?**

Use the `pluginRedirects` managed setting, which Claude Code 2.1.352 (December 17, 2026) added. It lets an organization move users from a plugin to a vetted copy in a plugin marketplace that the organization manages.

Two things carry over in the move: the plugin's enabled state, and its non-secret options. Note the limit in the second item, since the options that are kept are the non-secret ones. `pluginRedirects` belongs in your organization's managed settings, and the destination is a marketplace that you manage.